**Design note: how Claude's Gmail connector treats reading and changing email**

The Gmail connector, which gives Claude access to a Google email account, handles reading differently from changing.

Reading needs no approval by default. After Gmail is connected, Claude searches and reads your email without asking. Four rules limit that access. You authenticate directly with Google, and Claude touches data only from the Google account you connected. It pulls the minimum information required to answer your question. Your Gmail permissions carry over, which means email that you can't access is also out of Claude's search. Finally, Claude searches only when your request calls for it. Claude Duet is the exception to this last rule, since it checks your connected apps every few hours.

Changing email, such as sending a message, moving it to Trash, or marking it as spam, is governed by approval settings. There are three to check before asking for a change: **Permission mode** in the message box, the connector's **Tool permissions**, and the approval mode on each scheduled task.

These settings interact, so a tool's label is not the whole answer. Gmail tools that make changes start at **Needs approval**, yet in the **Auto** permission mode Claude can use such a tool with no prompt. It asks when an automated check flags the action as risky, and that check can miss risky actions. Selecting **Skip all approvals** in Cowork takes away the check too. A person who wants to see every change before it happens selects **Manual** as the permission mode and leaves the tools at **Needs approval**.